A bootcamp student, Arjun, has just added a Netlify helper to Claude Code and is staring at his terminal. He is unsure whether he must memorize a special command or pick a topic from a list before the extra knowledge takes effect.

With the Netlify Skills plugin, he does neither. Its marketplace listing says that once the plugin is installed, "the skills activate automatically when you're working on Netlify projects." Two conditions apply: the plugin is installed, and the work is on a Netlify project. From there Arjun asks Claude for help with any Netlify feature in ordinary language, and Claude draws on the relevant skill. He might type, "Add an edge function for geolocation-based redirects," one of the listing's own examples, without naming a skill at all.